An event-planning agent books rooms with a custom `reserve_room` function whose input has a nested attendee object. It also uses MCP and browser use toolsets. Having dropped forced tool calls, which Claude Sonnet 5.6 rejects, the developer plans to switch on schema checking for everything in the tool list.

Strict tool use is part of the replacement for forced tool use on Claude Sonnet 5.6, but it goes on selectively. Mark `reserve_room` with `strict: true`, and add `additionalProperties: false` to every object in its schema, the nested attendee object included. Strict tool use supports only a subset of JSON Schema, so the schema keywords and the response handling for that tool need updating too.

Leave the flag off tools that don't need it. The MCP, computer use and browser use toolsets don't accept `strict: true` at all.